**Decision guide: continue the conversation with Claude, start a new one, or rely on memory**

Claude's context window, the maximum amount of context the model can hold, is limited. Two mechanisms work around that limit, compaction and written memory, and each solves a different problem. Starting a fresh session is the third option.

**The work belongs in one conversation that is growing very long.** Compaction covers this case. As the window nears its limit, the app has Claude summarize the whole conversation so far and swaps that summary in for the earlier context, so the user can carry on without starting over. The cost is fidelity, because a summary may leave details out.

**A preference or detail should hold in future conversations.** Written memory covers this case. Claude writes a note during one conversation, and in a later conversation the note is inserted into context ahead of the user's first message. The preference then applies in a brand new session, even though the earlier conversation's full context is absent.

**The next request has nothing to do with the history so far.** Consider a new session. Each turn re-sends the whole context window, so a long history travels along with every further message. That makes the timing of a new session something to choose deliberately.

| Need | Mechanism | Scope |
|---|---|---|
| Go past the context limit | Compaction | A single conversation |
| Keep important details available later | Written memory | Multiple conversations |
| Stop re-sending unrelated history | New session | Leaves the earlier conversation's history behind |

Compaction does not carry details from one conversation to another, since that is the job of written memory.